The `prompt` object in a Hardware Buddy heartbeat snapshot appears only when the Claude desktop app needs a permission decision. It has `id`, `tool` and `hint` fields:

```json
"prompt": {
  "id": "req_abc123",
  "tool": "Bash",
  "hint": "rm -rf /tmp/foo"
}
```

The device can answer with a `permission` command, where `"once"` approves the tool call and `"deny"` rejects it. Its `id` must match `prompt.id` exactly, and the desktop forwards the decision to the session manager.

```json
{"cmd":"permission","id":"req_abc123","decision":"once"}
{"cmd":"permission","id":"req_abc123","decision":"deny"}
```